A developer at an architecture firm is drawing up how claude.ai reaches the firm's private drawings index. A colleague asks two things: whether another company could use the same link, and whether the traffic is encrypted the whole way.

The link is a Claude Enterprise MCP tunnel to a private Model Context Protocol (MCP) server. On the first question, a tunnel serves the organization that created it and no other. On the second, TLS covers each request between Anthropic and the proxy (`mcp-proxy`), which runs in the firm's network and decrypts it. The last hop depends on the route, the setting that points to the MCP server's internal HTTP or HTTPS URL. If that URL begins with `http://`, traffic from the proxy to the server is unencrypted, so the developer should check the route's scheme before answering.